At a firmware company, Tomasz has watched his reviewers give up on the nightly scanner report, because most of its warnings turn out to be nothing. He tried fuzzing instead, but every parser needed its own test harness written by hand before anything turned up. These are the two weaknesses that the Claude Cookbook vulnerability detection agent (April 2026) was designed to address: static analyzers produce so many false positives that reviewers stop reading, and fuzzers need a hand-written harness per entry point. The agent, built in Python with the Claude Agent SDK and `claude-opus-4-7`, takes another route. It reads the source code, reasons about which inputs could corrupt memory, and writes findings that a reviewer can act on. Tomasz needs authorization to assess any real code that he runs it against.